**`client.messages.stream()` in the Anthropic Python SDK**

`client.messages.stream()` streams a Claude Messages API response in Python. It is used as a context manager in a `with` statement and takes arguments such as `max_tokens`, `messages` and `model`. The stream object it provides has a `text_stream` iterator, which yields the response's text in pieces.

```python
import anthropic

client = anthropic.Anthropic()

with client.messages.stream(
    max_tokens=1024,
    messages=[{"role": "user", "content": "Hello"}],
    model="claude-opus-5-6",
) as stream:
    for text in stream.text_stream:
        print(text, end="", flush=True)
```